**Circleback is only for video calls, right? Half our meetings happen around a table.**

It isn't limited to video calls. Circleback, the meeting intelligence platform built on Claude, also covers in-person meetings captured via mobile apps. Anthropic's case study says its functionality extends across all major meeting platforms and names Zoom, Google Meet and Slack huddles among them, alongside those in-person meetings. The functionality in question includes turning conversations into actionable outcomes, searching across meeting history, and running custom automations such as creating Linear tasks or updating CRMs.